**I wrapped my entire `for` loop over Claude's response in a single `try`. Reviewer flagged it. Why?**

A single Claude response can contain several `tool_use` blocks, each one a separate tool request. With the `try` outside the loop, the first exception skips every call after it. Move it inside, around each call to your dispatcher:

```python
tool_results = []
for block in response.content:
    if block.type == "tool_use":
        try:
            result = run_tool(block.name, block.input)
            tool_results.append(
                {
                    "type": "tool_result",
                    "tool_use_id": block.id,
                    "content": json.dumps(result),
                }
            )
        except Exception as exc:
            tool_results.append(
                {
                    "type": "tool_result",
                    "tool_use_id": block.id,
                    "content": str(exc),
                    "is_error": True,
                }
            )
```

In this Python loop, `run_tool` is your function that executes a tool by name. A failing call now produces an error result, and the remaining calls in the response still run.